**Manual renewal of an MCP tunnel server certificate: triggers and effect**

Manual renewal replaces a server certificate that you issued for a Claude Enterprise MCP tunnel with a new one. It has two triggers: the expiry date is getting close, or the certificate needs another hostname. The tunnel's proxy loads the replacement by itself, so renewal involves no restart. Nothing performs this task automatically. No job renews a certificate that you issued, and requests fail from the time it expires.